**Someone on my team said Zoom Rivet can process Zoom webhooks on AWS Lambda. Were they right?**

They were. The `rivet-sdk` skill in the partner-built Zoom plugin for Claude (anthropics/knowledge-work-plugins) lists an AWS Lambda webhook processor among its high-level scenarios for Zoom Rivet, the Node.js framework that bundles Zoom auth handling, webhook receivers and typed API wrappers. The Rivet component it names for this job is `AwsLambdaReceiver`. Lambda receiver patterns are also one of the implementation areas in the skill's description, and "rivet lambda" is one of its triggers.